**Tools that stay dark between auctions**

An auction house's catalog assistant has a remote bidding server whose tools are switched off whenever no sale is running. The developer is upgrading the request format and needs the between-sales version to stay off.

The assistant reaches the server through the MCP connector, the beta Messages API feature for remote Model Context Protocol servers. Under the deprecated `mcp-client-2025-04-04` header, the switch was `tool_configuration.enabled: false` inside the server's `mcp_servers` entry. Under `mcp-client-2025-11-20`, the equivalent is an MCPToolset, the object that holds a server's tool settings, placed in `tools`:

```json
"tools": [
  {
    "type": "mcp_toolset",
    "mcp_server_name": "example-mcp",
    "default_config": {"enabled": false}
  }
]
```

Deleting `tool_configuration` and adding a bare toolset would mean something else: a toolset with neither `default_config` nor `configs` is the pattern for all tools enabled.